**Q: We manage our own seat tiers in Claude for Government. Is there a way to say which tier new people should land on?**

Use the **New members start here** option on the tier you want. Claude for Government release 2026.10.01.1 added this option to self-managed seat tiers so that an admin can pick the tier new members start on. Watch that tier's capacity. Release 2026.11.05.1 changed seating so that, if the **New members start here** tier is full, a member who signs in gets no seat and directory sync (SCIM) doesn't add or re-enable the member.